**Installing `BetaAutoResumeMiddleware` on a client**

`BetaAutoResumeMiddleware`, the Anthropic Python SDK middleware that continues turns which stop early, is imported from the `anthropic` package and passed in the client's `middleware` list:

```python
from anthropic import Anthropic, BetaAutoResumeMiddleware

client = Anthropic(middleware=[BetaAutoResumeMiddleware(max_resumes=3)])
```

The instance has to go into `middleware` or `with_middleware()` directly. Wrapping it inside another middleware has two effects: message threads (the beta feature that keeps a conversation on the server) do not resume, and tool runners ignore the limits set on the middleware.